**Q: If we want to talk settlement after an inbound demand, can we just mark the reply as a settlement communication and be covered? I assumed that's what the claude-for-legal skill would suggest.**

No, the label alone is not what the skill relies on. Option C in the `/demand-received` skill of the litigation-legal plugin is the settlement response, meant for cases where early resolution is cheaper than litigation and the company is willing to discuss without admitting. It calls for researching the applicable rule, FRE 408 or the state equivalent, and structuring the response so that its substance, not just its label, qualifies as a compromise discussion. The skill also warns counsel to be careful not to waive claims. The next step is `/demand-intake` with this setting:

```
type: settlement-response
```